**The flicker in my terminal is driving me a bit mad. Do I have to start a new Claude Code conversation to get a smoother display?**

You can stay where you are. Claude Code 2.1.110 added the `/tui` command and a matching `tui` setting. This command switches to flicker-free rendering in the same conversation:

```
/tui fullscreen
```

If you would also like the view to stop moving by itself, 2.1.110 added the `autoScrollEnabled` config, which lets you disable conversation auto-scroll in fullscreen mode.